**Case notes: high-volume operations at Advolve and Inscribe**

Anthropic's guide "Building effective AI agents" includes one marketing deployment of Claude and one financial services deployment. The results below are those the guide reports.

**Case 1: Advolve (marketing)**

*Task.* Advolve has Claude orchestrate its entire digital customer acquisition process.

*What the system does.* It manages millions of ads at the same time across platforms, validates data in real time and allocates budget dynamically.

*Results.* Operational work time fell by 90%, and customers' return on ad spend (ROAS) rose by 15%. For major enterprise clients with ad budgets exceeding $100M, the platform reached "human-level ROAS when managing multi-million dollar budgets in under 30 days."

**Case 2: Inscribe (financial services)**

*Task.* Inscribe uses Claude to power AI Risk Agents for fraud detection and risk assessment.

*What the system does.* Its AI Fraud Analyst spots fraud in images and PDFs, confirms applicant details with KYC (know your customer) and KYB (know your business) checks, uncovers risky transactions and delivers an auditable risk report in approximately 90 seconds.

*Results.* In client examples, fraud review time dropped 20x, from 30 minutes to 90 seconds, and output increased 70x. The arithmetic of the first figure is direct: 30 minutes is 1,800 seconds, and 1,800 divided by 90 is 20. According to the guide, this lets financial institutions widen access for creditworthy but underserved populations, including thin-file, unbanked and credit-invisible individuals.